**Troubleshooting Managed Agents setup in the Anthropic Rust SDK**

These entries cover problems that come up when using the Managed Agents beta from Rust.

**The Managed Agents methods are absent on my cloud platform client.** Check which client the code constructs. Of the SDK's clients for cloud platforms, `platforms::aws` and `platforms::google_cloud` are the only ones that carry these methods. The other cloud platform clients do not have them.

**A run has stalled on a tool call.** Look at the permission policy of the agent toolset, the group of tools attached to the agent. A toolset configured as follows defaults to `auto`:

```rust
let toolset = BetaManagedAgentsAgentToolset20260401Params::new()
    .default_config(
        BetaManagedAgentsAgentToolsetDefaultConfigParams::new()
            .permission_policy(BetaManagedAgentsPermissionPolicy::auto()),
    );
```

Under `auto`, a call can be paused until the developer approves it. The application's event-streaming loop is where the answer is given, so confirm that the loop handles paused calls.

**The agent needs a host, and the environment uses limited networking.** An environment configured with `BetaLimitedNetworkParams::new()` takes the hosts that the agent needs through `.allowed_hosts([...])`. Add the host to that list on the value that is passed to `BetaCloudConfigParams::new().networking(network)`.

**The agent does not fetch pages or search the web.** The toolset may include `.add_config(BetaManagedAgentsWebFetchToolConfigParams::new().enabled(false))` and `.add_config(BetaManagedAgentsWebSearchToolConfigParams::new().enabled(false))`. Those two lines disable web fetch and web search. Leave them in place unless the task depends on the web.